**Q: My supervisor wants Vancouver style, but the journal I'm targeting uses its own house style. Am I right that Scholar Sidekick covers journal styles as well as the common ones?**

Yes. Scholar Sidekick, an MCP plugin in the Claude marketplace, formats citations in 10,000+ CSL styles. Its listing names Vancouver, APA, AMA, IEEE, Chicago, Harvard and MLA, and it also names the journal styles Nature, BMJ and Lancet, followed by "and many more."

Formatting is done by the `formatCitation` tool, which accepts a single identifier or a comma- or newline-separated batch. Each formatted response includes a provenance metadata block, and `styleUsed` is one of the fields in it.